**SFTP and `MaxSessions` for Claude Desktop SSH remote sessions**

Two SSH server settings matter on a host for Claude Desktop SSH remote sessions. The SFTP subsystem should be turned on. The limit on sessions per connection, `MaxSessions` in `sshd_config`, must permit several sessions on one connection if devices use Claude Desktop's built-in SSH client. This line is too restrictive for that client:

```
MaxSessions 1
```

Raise the limit, for example to OpenSSH's default of 10, or have devices use the OpenSSH client instead.